**The MCP servers section of the Claude Desktop diagnostic report**

The **MCP servers** section of the diagnostic report in Claude Desktop on 3P explains two kinds of absence related to `org-plugins/`, the system-wide organization plugins directory. It says why a plugin from that directory is missing, and it says why a server listed in such a plugin's `.mcp.json` file is missing. The `.mcp.json` file is where a plugin lists its MCP (Model Context Protocol) servers.